**The `page` cursor on List Memory Stores (Amazon Bedrock)**

`page` is the optional query parameter that moves through results on List Memory Stores (Amazon Bedrock), a beta Claude API endpoint. Its value is an opaque cursor, copied from the `next_page` field of the previous response. The cursor doesn't carry filters, so each request has to repeat them:

```
GET /anthropic/v1/memory_stores?created_by_me=true
GET /anthropic/v1/memory_stores?created_by_me=true&page=page_N
```

Here `page_N` stands for the `next_page` value that the first call returned.